"Don't decline based on US §101 alone if you have EP/JP/CN filing plans." Claude gives this warning when the user's practice profile covers jurisdictions outside the US. The reasoning is that a red flag under *Alice* may not carry abroad: the EPO's "technical effect" test under Art. 52 EPC treats software and AI materially more permissively, and Japan's JPO and China's CNIPA use standards of their own. Both the warning and the comparison come from `/ip-legal:invention-intake`, a skill in the ip-legal plugin of Anthropic's claude-for-legal repository.